**Q: I'm about to use Claude for financial analysis for the first time. Should I just paste in my research question and go, or is there something to do first?**

Before the research question, confirm which data sources Claude has available. Claude reaches financial data through integrations such as Daloopa and Kensho, and each provides different types of data. Open the session with questions like these:

- "What S&P Global financial data can you access through Kensho?"
- "Can you retrieve segment data through Daloopa?"

This check does two jobs. It stops you from requesting an analysis that depends on data Claude can't get, and it shows you which integration to specify for each type of analysis you run afterward.